**Briefing: what stays out of the model's hands in Claude Commerce Agents**

Anthropic's anthropics/commerce-agents repository contains a shopping agent and a merchant agent built on Claude. Its backend design routes three kinds of value around the model: user ids, credentials and checkout URLs.

**User ids.** No tool argument carries one, and neither does any route. The host application authenticates the caller first and starts the session with the resolved principal, which is a merchant id and an operator for the merchant agent, or a customer id for the shopping agent. Backend methods receive the session object and read identity there.

**Credentials.** Anything the backend needs in order to call the business's platform for that principal lives with the session, never with the model. Service credentials enter through the backend's constructor. Per-customer tokens have two possible homes: a subclass of the session context, or a store populated by the host at sign-in and keyed by customer id.

**Credentials on Managed Agents.** Here a vault on the platform holds one credential for each MCP server, and the business's MCP server derives the customer from the request it has authenticated. To identify individual customers, a deployment either uses one vault credential per customer session or has its gateway verify a signed claim on each request.

**Checkout URLs.** For platform hosted checkout or per-seller marketplace checkout, the business implements `checkout_handoff` to return the link or links. The executor inserts that result into the checkout card's payload after the model's call, so the model never handles the URL. In the repository's example cards, only `https` URLs are linked. Once payment goes through, an app event queued on the session informs the next turn.